Two tempting workarounds fail when you restart a Claude API message thread from a summary while an async tool call is running. Copying the call's turns after the summary fails because the new thread doesn't track running calls and so can't take their later results. Leaving earlier messages ahead of a summary appears to work, since the create request gets an answer, yet no thread is saved and nothing says so; every continue request then gets a 404 error. Both limits concern threads begun from a `compaction` block under beta threshold compaction.